**Q: Who owns `trajectory/scores.tsv`? I'm reviewing a pull request where our eval runner writes to it.**

The report builder owns it, so ask for that code to be removed. In a hill-climbing project for a Claude app (as set up by `/claude-api hillclimb`), `trajectory/scores.tsv` is regenerated by the report builder from the files that each run leaves in its round directory, `vN/`. This holds for both the full builder and the lite one.

The runner's job is to save those inputs: per-case results in `vN/results.jsonl`, the aggregate in `vN/summary.json`, and transcripts in `vN/traces/<id>_rep<k>.json`. If the pull request gets those right, the scores file is rebuilt from them with no help from the runner.